# Code review: a committed key in a Claude Code pipeline

A merge request adds Claude Code for GitLab CI/CD (beta, maintained by GitLab), targeting Google Cloud's Agent Platform. It commits a service account key file, `ci/key.json`, and adds this line to the job:

```yaml
- export GOOGLE_APPLICATION_CREDENTIALS=ci/key.json
```

**Blocking: remove the key file.** API keys and cloud credentials must never be committed to the repository, and GitLab CI/CD variables are always the place for them. Had this job used the Claude API, the fix would be a masked `ANTHROPIC_API_KEY` variable, protected if needed. Where a provider supports OIDC, prefer it, because it avoids long-lived keys.

**Blocking: switch to Workload Identity Federation.** With federation, the job presents the OIDC token that GitLab mints for it and impersonates a service account, so no service account key needs to be stored at all. The federated job reads four CI/CD variables:

- `GCP_WORKLOAD_IDENTITY_PROVIDER` names the federation provider by its resource name, without `//iam.googleapis.com/` in front.
- `GCP_SERVICE_ACCOUNT` holds the email of the account to impersonate.
- `GCP_PROJECT_ID` identifies the Google Cloud project.
- `CLOUD_ML_REGION` gives the Agent Platform region, such as `us-east5`.

Please write trust conditions that are specific to this repository, and keep the service account to least privilege.

**Request: narrow what the job can do.** Limit the job's permissions and its network egress before this merges.

**Process note.** Once the job is live, Claude will open merge requests of its own. Those get the same review that any other contributor's merge request receives.